**Q: I clicked to update a skill in Cowork and it just went through. Doesn't Claude Desktop always ask me to confirm first?**

It used to show a confirmation dialog, but Claude Desktop v1.44121.1, released on 2026-09-02, changed that. Updating a skill from a file card or from a skill proposal in Cowork became a one-step action. In place of the dialog, the app shows an Undo toast, a brief notification that lets you reverse the update.

Some cases still bring up a confirmation. Where one appears, its Update button is the pre-selected action, so read the dialog before you accept it if you aren't sure that you want the update.